Devon has both aspell and hunspell on his laptop. He wants Claude Code's prompt input to flag typos using hunspell in particular, and in a color other than the one used for errors.

The `spellcheck` object in user or managed settings has four fields for this:

- `enabled` is a Boolean; spell checking is off while the setting is unset.
- `checker` is `"aspell"`, `"hunspell"`, `"ispell"`, or `"auto"`. The default, `"auto"`, uses the first of the three found on `PATH`.
- `language` is the dictionary name passed to the checker, defaulting to the checker's own dictionary.
- `color` accepts a terminal color name, `#rrggbb`, `rgb(r,g,b)`, `ansi256(n)`, or `ansi:<name>`, defaulting to the theme's error color.

Devon names the checker rather than leaving the choice to `"auto"`:

```json
{
  "spellcheck": {
    "enabled": true,
    "checker": "hunspell",
    "language": "en_GB",
    "color": "#ffaa00"
  }
}
```